**Which delivery, signed when, with what proof**

Before an AI security server trusts an incoming transcript, it needs three things: an ID for the delivery, the moment of signing, and the signatures to check. Anthropic supplies them as `webhook-id`, `webhook-timestamp` and `webhook-signature`, in that order of purpose, and the last header may contain more than one signature. This applies to Inference hooks (Claude Enterprise organizations only), where Anthropic calls the organization's own HTTPS service for allow or deny verdicts. The three-header arrangement follows a published specification named Standard Webhooks.